An engineering manager at a logistics firm, Farah, worries about two scenarios: a batch script stuck in a loop over a weekend, and a credential that slips out of the company. Her workaround has been asking someone to glance at costs on Monday. Her Claude API organization has custom rate limits.

For custom rate limit organizations, the Claude Console provides two safeguards. Farah should set spend limits on the Billing page at platform.claude.com/settings/billing, and set workspace rate limits on the Rate limits page at platform.claude.com/usage/limits. Together these limits protect against unexpected usage, whether it comes from a leaked API key or from an errant script. The advice differs for organizations on standard rate limits, which are instead directed to turn on and configure auto-reload on the Billing page.